Report generation often has a favored pattern that still tolerates adjustment, with settings that change the result. A Skill author can cover this case by giving Claude a parameterized Python outline and telling it to customize as needed:

```python
def generate_report(data, format="markdown", include_charts=True):
    # Process data
    # Generate output in specified format
    # Optionally include visualizations
```

Guidance of this kind, built on pseudocode or a script that accepts parameters, sits between open-ended text steps and a fixed command. In Agent Skills it is called medium freedom.